**Two of our organizations display "Custom tier" in the Claude Console: one uses the Claude API directly, the other goes through AWS. Both uncapped, yes?**

Only the direct one. An organization that is actually on the Custom usage tier has no monthly spend cap, and its limits are arranged with its account team. On Claude Platform on AWS, though, the Console shows **Custom tier** for every organization regardless of its real usage tier, and the same holds on Claude Models on Google Cloud (Anthropic managed). The standard monthly caps still apply on those two platforms: $500 USD for Start, $1,000 USD for Build and $200,000 USD for Scale. Some details can work differently there, including how spend is counted and how you raise the cap.